Suppose a tool on a Claude connector's Python MCP server is called with a file whose `size` is greater than 0 and that has no `data`, yet the call never declared upload support. The tool shouldn't run. Anthropic's sample for `mcp` 2.3.0 stops it with a message that the app can't send files to this connector, and attaches data stating which capability of the experimental files extension is required:

```json
{"requiredCapabilities": {"extensions": {"io.modelcontextprotocol/files": {"upload": {}}}}}
```

The exception class is `MCPError`, imported from `mcp.shared.exceptions`, and the code it carries is `-32021`.